Writing code, running it and verifying the output file is the job of the coding assistant that the launch-your-agent example bank identifies as the default agent in the Claude Managed Agents quickstart. For a spreadsheet deliverable graded against a rubric, or for use of the `xlsx` skill, the bank points to a different worked example, a financial analyst who builds a DCF model as an .xlsx file. That analyst is the running example of two docs pages, Outcomes and Skills.